**Q: What are the last questions in the ai-governance-legal setup interview about?**

Part 6 of the `cold-start-interview` skill in Anthropic's ai-governance-legal plugin, "Outputs and policy document location," takes about 1 minute and covers three points. Claude asks where you save completed AIAs (AI impact assessments), triage results and vendor AI reviews, as a folder path or shared drive location. It asks where the actual AI or acceptable use policy document is, because it needs to read that document to suggest edits when drift is found. It also asks whether output files follow a naming convention or are ad hoc, with this example:

```
AIA_UseCase_YYYY-MM-DD
```